A string such as `sk-ant-api03-R2D...igAA` in a Claude API response is a partially redacted hint for an API key rather than the full key. Code that displays the hint needs to allow for `null`, since the value is either a string or `null`. It appears in the `partial_key_hint` field of the `BetaAPIKey` object, which the beta organization endpoint Disable API Key returns.